`effortLevels` is the part of a `ClaudeModel`'s capabilities that lists the effort settings its model takes, in the beta Swift package Claude for Foundation Models. The possible levels are `low`, `medium`, `high`, `xhigh` and `max`. A model may accept only some of them, and some models don't accept effort at all. Any level you set must be among the declared ones. This example model declares two.

```swift
let model = ClaudeModel(
  id: "claude-experimental-x",
  capabilities: .init(samplingParams: false, effortLevels: [.low, .high])
)
```